A support-tools team looks up the related ticket each time someone messages Claude Code. Their ticket server sometimes needs 45 seconds to answer. Jonas, who owns the script, sees the session sit idle after he presses Enter, and the lookup gets cut off.

His script runs as a `UserPromptSubmit` hook, which Claude Code calls on a submitted prompt before Claude processes it. Hooks on this event get 30 seconds by default. A hook that needs longer can have the `timeout` field set in its hook entry, so Jonas sets it high enough to cover the slow lookup.

Raising the limit has a cost. The hook runs before every prompt, and model processing is blocked until the hook completes. The idle wait Jonas noticed is that blocking, and a hook that gets stuck stalls the whole session.